**Briefing for a developer joining work on the Skills cookbook**

*Subject.* The `skills/` directory of anthropics/claude-cookbooks holds notebooks about Claude's Skills, which are packages of instructions, executable code and resources that Claude can discover and load for specific tasks.

*Status of the notebooks.* The series starts with `01_skills_introduction.ipynb`. It progresses to `02_skills_financial_applications.ipynb` and then `03_skills_custom_development.ipynb`, both of which the project's CLAUDE.md labels WIP, meaning work in progress.

*Where things are kept.* Financial datasets for the examples are in `sample_data/`. Custom skill development happens in `custom_skills/`, and implementation tracking is in `docs/`. Files API helper functions live in `file_utils.py`. Generated xlsx, pptx and pdf files are written to `outputs/`, which can be inspected with `ls -lh outputs/`.

*Getting it running.* Make a virtual environment with `python -m venv venv` and activate it with `source venv/bin/activate`, or with `venv\Scripts\activate` on Windows. Install dependencies using `pip install -r requirements.txt`. Copy `.env.example` to `.env` and put `ANTHROPIC_API_KEY` in the new file. Then launch `jupyter notebook`, or use VSCode with the Jupyter extension and select the venv kernel.

*What a Skills request carries.* CLAUDE.md names three beta headers as required: `code-execution-2025-08-25`, `files-api-2025-04-14` and `skills-2025-10-02`. It also requires the code execution tool `code_execution_20250825` and a call to `client.beta.messages.create()` that includes the `container` parameter.